**What holds a client-side fallback conversation on the replacement model**

Claude Platform advises continuing a conversation on whichever model answered after a refusal. An application that uses client-side fallback doesn't get this from sticky routing, which belongs to the server-side form. Consider a writing tool whose request to Claude Opus 5 is refused and then answered by `claude-opus-4-8`. For the user's next edits to stay with `claude-opus-4-8`, client-side fallback uses a mechanism of its own, known as the fallback state.